Grafana Assistant, the Claude-powered assistant from Grafana Labs, automatically generates PromQL and LogQL queries from natural language. A user asks a question in plain words, for example "What's the request latency for my checkout service?", and the assistant finds the relevant metrics and constructs the appropriate query. Anthropic's Grafana case study describes this automatic query generation as eliminating technical barriers.